# Timeline: one research agent's history, turn by turn

This illustrative log follows an agent on the Claude Messages API that uses a model with preserved thinking (Claude Opus 5.5 and Claude Sonnet 5.6 are examples). The agent resends thinking blocks, which hold Claude's reasoning from earlier turns.

**Turn 3.** The agent downloads a text file from an unknown website. The user wouldn't expect Claude to trust it, so the file goes into a `tool_result` block and nowhere else.

**Turn 6.** Another provider's model handles one step. Its output is added at the end of the history as `text` and `tool_use` content. The thinking that Claude produced before it remains valid.

**Turn 9.** The requested model refuses, and a permitted fallback model takes the turn. None of the permitted fallback models can read the refusing model's thinking, so this answer comes without it. The agent still sends the whole conversation. A turn that holds a `fallback` block has its own rule for which blocks to send back.

**Turn 10.** The conversation is back on the requested model, which reads its own thinking and the fallback model's.

**Turn 12.** A reviewer finds injected instructions in the file from turn 3 and deletes them from the stored history. That is half of the cleanup. Every thinking block after the text's first appearance must be removed as well, including the fallback model's. The same rule covers secrets and personal data.

**Turn 13.** Claude continues without the removed reasoning. The gap at turn 9 lasted only for the fallback request, but this one is permanent, because the application's own code removed the blocks.